Halfway through a review, an intake coordinator at an insurer learns that a procedure code on the request has been retired, and he wonders whether the case is finished. It is not necessarily finished. In the Intake & Assessment subskill of the Prior Authorization Review skill (anthropics/healthcare repository), a CPT/HCPCS code counts as invalid when it is not found in the CMS Fee Schedule, is deprecated, or has an invalid format. The skill's decision policy file, rubric.md, puts such a request in PENDING status with a request for code clarification.

Claude offers the user three options: provide a corrected code and retry validation, continue with a recommendation that will be PENDING, or abort the review. If the user continues, or if validation fails, the invalid code status must be stored, and rubric.md defines how it affects the recommendation.